# Design note: an attribution column for actors without a user ID in the Compliance API Activity Feed

Our activity table needs one "performed by" column. Entries in the Compliance API Activity Feed describe their performer in an `actor` object, and several actor types have no `user_id`, so the column draws on a different field for each.

**Key-based actors.** For `api_actor` we store `api_key_id`; for `admin_api_key_actor` we store `admin_api_key_id`. Both also supply `ip_address` and `user_agent`. The split follows what the request did, not just which key signed it. An Admin API key calling the Compliance API yields `api_actor`, just as a Compliance Access Key does, and customer-issued keys calling the Claude API yield it too. An admin using an Admin API key to manage users, invites, workspaces or API keys yields `admin_api_key_actor`.

**Directory sync.** A change pushed over SCIM by an identity provider such as Okta, Microsoft Entra ID or JumpCloud arrives as `scim_directory_sync_actor`. We keep `directory_id` and `workos_event_id`, and display `idp_connection_type` (`OktaSCIMV2` and `AzureSCIMV2` are examples) unless it is null.

**Anthropic-side actors.** `anthropic_actor` gets the fixed label "Anthropic", since its `email_address` is `null` on every entry; Anthropic operators are not represented by individual email, and the field merely mirrors `user_actor`. `system_actor` covers automated background processing that runs without a user or customer credential. We show its `service` name and fall back to a generic label when that is null.

**Rejected idea.** We considered treating `ip_address` `0.0.0.0` as a sign of Anthropic activity. On the four memory activities (`platform_memory_store_created`, `platform_memory_created`, `platform_memory_updated`, `platform_memory_deleted`) it signals only a missing client address and cannot separate the user from Anthropic.